**In Cowork only** is the choice an Owner makes to set up Claude Science (beta) in a Team or Enterprise organization that keeps **Chat and Cowork unified** off. The Owner selects **Set up** in **Organization settings > Claude Science** and, if asked where members will use it, selects **In Cowork only**, then **Continue**. After set-up, the Owner checks that **Members' computers** is on. Custom roles also need **Local code execution**. Members add **Claude Science** from **Plugins** or **Customize** in the sidebar, unless an Owner installed it, and start a Cowork task on their computer in the Claude desktop app, version 19.28495.1 or later.